**I removed an address from our Claude IP allowlist, yet the Claude Enterprise MCP tunnel client at that address is still connected. I thought the change was instant. Is something broken?**

That behavior is expected. Anthropic checks the address against the Claude IP allowlist at two moments: when MCP tunnel setup runs and when a tunnel client connects. A tunnel client that is already connected feels an allowlist change at its next connection, which happens within 24 hours. So the client at the removed address meets the new list when it next connects, and if its address is missing then, it logs `HTTP 403 Forbidden`. Keep that delay in mind when you edit the list, because a mistaken removal may not show up right away.